Two sample projects sit open on the screen of a developer who is writing a new lift-status tool server for a ski resort's guest agent. One sample uses SSE, the other uses streamable HTTP, and she has to pick one.

For an MCP (Model Context Protocol) server used with Claude Managed Agents, which is in beta under the header `managed-agents-2026-04-01`, the transport to support is streamable HTTP. MCP's SSE transport is deprecated, so the streamable HTTP sample is the right base for new work.

The resort also runs an older MCP server for snow reports that speaks only SSE. It does not block the launch: Managed Agents has an automatic fallback, and servers limited to the deprecated SSE transport still work through it.